The error log of a bike-share repair-ticket sorter shows a 400 mentioning `workflow_run_open`. The developer's retry logic sends a stop signal and tries again, and it gets the same reply.

That code comes from Claude Managed Agents (beta) and means that the session has an open dynamic workflow run, the agent's way of handling many-piece work. It appears in two places.

Updating the session's `agent` with `sessions.update()` returns 400 with `workflow_run_open` while any run is open, paused or not. A `user.interrupt` doesn't clear this, because it ends no run.

An archive or delete might be refused with a 400 whose `error.details.error_code` can be `"workflow_run_open"`, whatever status the session reports. The server might also accept such a request and end the run.

Instead of interrupting, send a `user.message` asking the agent to stop its runs, or wait for every run's `workflow_run.status_ended`.